A finance team closing the books may need material variances flagged, actuals set against budget, or a financial summary ready for leadership review. It may also need a monthly or quarterly profit and loss statement (P&L), or a reminder of GAAP presentation requirements and period-end adjustments. Each of these jobs is a stated use of the `financial-statements` skill, which Anthropic publishes in the finance plugin of its `knowledge-work-plugins` GitHub repository. Qualified financial professionals should review the statements before reporting or filing.